**Q: Two pipelines here: a careful research sweep and a rough, low-cost triage. Both use Managed Agents workflow runs. Which deserves a reviewer, and what does the reviewer do?**

Give it to the research sweep. A second look fits reviews, audits, research, and any job that stresses accuracy or completeness. Leave it off the triage, because it adds about one more agent per item, which works against a job meant to be cheap or fast.

In a Claude Managed Agents (beta) dynamic workflow run, you request the review through the system prompt:

```text
In a run, use one agent per source. Then have a second agent review every source, not only the flagged ones, and look for what the first one missed. Anything that fails review is redone and reviewed again.
```

Unflagged items get reviewed too, and redone work goes back through review.